**Building a per-role cost report for an agent team**

A report showing which model ran each role, what it wrote, what it cost and what fraction of the reading fell to workers can be assembled from a session's threads alone. In Managed Agents (beta API, Python SDK), each item from `client.beta.sessions.threads.list` supplies `agent.model.id`, `usage.output_tokens` and `usage.list_cost`.

```python
def total_input(u):
    c = u.cache_creation
    writes = (c.ephemeral_5m_input_tokens + c.ephemeral_1h_input_tokens) if c else 0
    return u.input_tokens + u.cache_read_input_tokens + writes

threads = list(client.beta.sessions.threads.list(session_id, betas=BETAS))
primary = next(t for t in threads if t.parent_thread_id is None)
workers_in = sum(total_input(t.usage) for t in threads if t.parent_thread_id is not None)
print(primary.agent.model.id, primary.usage.output_tokens, primary.usage.list_cost.amount)
print(f"workers' share of input: {workers_in / (workers_in + total_input(primary.usage)):.0%}")
```